**`ListMcpResourcesTool` input (Python Agent SDK)**

`ListMcpResourcesTool` is the exact name of the built-in tool that lists resources offered by MCP servers. The name ends in `Tool`. It accepts one input field, `server`, typed `str | None`. The field is optional, and supplying a server name filters the listed resources by that server.

```python
{
    "server": str | None  # Optional server name to filter resources by
}
```